**Identity provider moved its token URL. Update `token_endpoint` on the vault credential, or start over?**

Start over. `token_endpoint` is one of four fields that Claude Managed Agents (beta) fixes when a vault credential is created; the others are `client_id`, `mcp_server_url` and `secret_name`. To change any of the four, archive the existing credential and create a new one with the corrected value. Archiving purges the old secret and frees the credential's key, so have the secret ready to enter again.

In-place updates are available for a shorter list: secret values, `display_name`, and `injection_location` on environment-variable credentials. Rotating a secret or relabelling a credential therefore needs no archive step, while a new token endpoint does.